Instructions, code and resources are the three content types in an Agent Skill, the filesystem package that specializes Claude on Claude Platform, and each is good at something different. Instructions, written in Markdown, offer flexible guidance. Code, in the form of scripts that Claude runs through bash, offers reliability because its operations are deterministic. Resources, such as schemas, templates or API documentation, serve factual lookup.